A real-estate appraisal firm uploaded hundreds of inspection PDFs so Claude could read them, and an intern later wiped the shared folder that held the originals. The developer's first idea is to pull the PDFs back from Anthropic's side with the Python SDK.

The Files API on Claude Platform does not allow that. `client.files.download(file_id)` works only for files that were created by the code execution tool or by skills. A file that the developer sent up with `client.files.upload` cannot be retrieved again. The inspection PDFs remain usable, because their IDs can still be referenced in Messages API requests until the files are deleted or reach an optional expiry. The originals have to come from the firm's own backups, and future uploads should keep a local copy. The Files API is not available on Amazon Bedrock or Google Vertex AI.